**`CreateTaskResult`**

`CreateTaskResult` is the response that a Model Context Protocol (MCP) server returns when, under the MCP Tasks extension, it creates a task for a supported request such as `tools/call`. It is identified by `resultType: "task"`. It contains four things: a `taskId`, the task's initial status, a TTL (time to live) and a suggested polling interval. The server durably creates the task before it sends this response.